The completion badge for AI Fluency for Small Businesses is added to a learner's account once the learner passes the final quiz of that Claude Academy course. From the account, the learner can view the badge and share a verifiable link to it. Passing means scoring 80% or higher on the quiz's 7 questions.